**Got a 503 while rolling back a plugin with the Claude Enterprise Plugins API. Did it apply? Safe to resend?**

It might have applied, and resending is safe. After any `5xx` from `POST /v1/organizations/plugins/{plugin_id}`, the version members are served may already have changed. Retry with backoff, up to a limit you set. Before giving up, read the plugin's `served_version_id` to see the real state. With the Anthropic Python SDK:

```python
client = anthropic.Anthropic()

plugin = client.organization.plugins.retrieve("plugin_01Hq3vX8kZcN2mB7pR4tY9wL")
print(plugin.served_version_id)
```

A `503` usually points to a temporary failure, for example a content scan result that is unavailable. When it keeps coming back, choose another version or contact support.